**What do I actually get at the end of a TRES vs DeBank validation run?**

Two files, both saved to the outputs directory. The `tres-asset-balance-validation` skill in the TRES Finance plugin for Claude Code produces an interactive HTML file and a PDF report. The HTML file is dark-themed and has filter buttons, collapsible wallet cards and a dedicated DeFi Positions section for each wallet. The PDF is built with reportlab in landscape A4, and all of its wallet tables are expanded. Both present the discrepancy report that compares your TRES Finance balances with DeBank's data for EVM wallets.